# Design note: what our MCP server returns from `server/discover`

Our weather server follows the Model Context Protocol (MCP) specification, version 2026-07-28, under which servers MUST implement `server/discover`. This note records the shape of the `result` object, modeled on the specification's example, and the reasons for several of its fields.

```json
{
  "resultType": "complete",
  "supportedVersions": ["2026-07-28"],
  "capabilities": {
    "tools": {},
    "resources": {}
  },
  "_meta": {
    "io.modelcontextprotocol/serverInfo": {
      "name": "ExampleServer",
      "version": "1.0.0"
    }
  },
  "instructions": "This server provides weather and resource utilities.",
  "ttlMs": 3600000,
  "cacheScope": "public"
}
```

**Identity.** We fill in `_meta['io.modelcontextprotocol/serverInfo']` with the software's name and version, because servers SHOULD provide it. We write these values ourselves, and nothing in the protocol checks them. Their intended uses are display, logging and debugging. Clients SHOULD NOT alter what they do or make security decisions on the basis of these values, so our design does not depend on any client recognizing our name.

**Guidance for models.** The `instructions` string could be omitted, since the field is optional. We keep it because it is the place for natural-language advice to LLMs about using the server effectively. Its audience is a language model, so it is written as prose.

**Caching.** The discovery operation supports caching. Our response carries the same two fields as the specification's example, `"ttlMs": 3600000` and `"cacheScope": "public"`.

**Versions and features.** The result declares one supported protocol version, `2026-07-28`, and two capabilities, `tools` and `resources`.